Halfway through a long refactor, Mei needs someone to dig through forty old migration scripts and work out which ones touch the billing tables. She would rather that investigation happen somewhere other than her main conversation with Claude.

In Claude Code, the `Agent` tool suits this job. It spawns a subagent, a separate worker that has its own context window, to handle a task such as the migration survey. One condition changes what the tool may launch: when agent teams are enabled, an `Agent` call that carries a `name` can start a teammate instead of a subagent. Because `Agent` is the tool's exact name, it is also the string Mei would put in a permission rule or hook matcher if she wanted to govern when Claude delegates work this way.